**Common genomes listed by the nextflow-development skill**

The nextflow-development skill, which runs nf-core sequencing pipelines as part of the bio-research plugin in Anthropic's knowledge-work-plugins repository, names five common reference genomes. They are GRCh38 (human), GRCh37 (marked as legacy), GRCm39 (mouse), R64-1-1 (yeast) and BDGP6 (fly). The list appears in Step 5, where a genome's availability is checked before the pipeline runs on real data.